**Planning how many gateways to connect in Claude Tag**

Before deploying several gateways (services you run so Claude Tag can call internal systems with identity tokens), add up what your organization has already registered. Every gateway uses one slot, and so does every authorization-server audience address, because both draw from the same pool. Two audience addresses plus three gateways fill it completely. That pool is the federated access address limit, and it holds up to 5 addresses per organization.